Five minutes before a board meeting, a nonprofit director asks her assistant for "just the gist" of a week of research on housing policy. The assistant gathered that research with the research-agent demo from Anthropic's GitHub repository anthropics/claude-agent-sdk-demos, and its `/summarize` slash command asks for exactly such a gist as its first part. The command file defines it like this:

```markdown
### 1. Executive Overview (1 paragraph)
- What was researched
- Key findings at a glance
- Bottom-line takeaway
```

The length is fixed at one paragraph. That paragraph has to say what the subject of the research was, give the main findings in a form that can be taken in quickly, and state the bottom-line takeaway. It is drawn from all the research notes in `files/research_notes/`.